A regional sales lead starts each day by opening his calendar, checking his pipeline and scrolling through messages that arrived overnight. He would like all three on one page before he sits down, without asking for it each morning. Anthropic's Claude Cowork maturity model, in the guide "Deploying Claude across your organization," places this at Level 3: bundling skills, building one's own and scheduling them to run on their own. A skill, introduced at Level 2, is one markdown file that runs the same task the same way every time. At Level 3 a scheduled skill returns analysis or runs a daily workflow. The guide's illustrative example is what he is after: a morning briefing that fires at 7:30am and pulls calendar, pipeline and overnight Slack into one page.